Crossword grids are the whole job of an agent at a puzzle magazine: it takes the editor's word list, writes a script and fits the entries together. Nothing in that task calls for looking things up online, and the developer asks whether browsing should be left available just in case.

It should stay off. For Claude Managed Agents, the guidance is to turn web tools on only when the job needs the web. There are two of them, web fetch and web search, and the C# SDK (beta, `client.Beta`) disables each with its own entry in the agent toolset's `Configs` list:

```csharp
using Anthropic.Models.Beta.Agents;

var toolset = new BetaManagedAgentsAgentToolset20260401Params
{
    Configs =
    [
        new BetaManagedAgentsWebFetchToolConfigParams { Enabled = false },
        new BetaManagedAgentsWebSearchToolConfigParams { Enabled = false },
    ],
};
```

Pass the result to `client.Beta.Agents.Create` as `Tools = [toolset]`. Keeping the agent's web tools fully off takes both entries.